Perspective AI's Claude marketplace listing names several typical uses for its AI-moderated interviews. One is exit interviews with customers who cancelled, along with the fixes ranked by revenue at risk. A second is win/loss interviews, held with recent buyers and with lost deals. A third is onboarding and activation research conducted with new users.